**Server-type errors with a cause on your side**

An Amazon Bedrock account without the ability to invoke the classifier model, or a subagent that ran into a usage limit, is a problem on the user's side, unlike most Claude Code server errors. The usual origin is the inference provider, meaning Anthropic's service for the Anthropic API or whatever service sits behind the endpoint on Amazon Bedrock, Google Cloud's Agent Platform, Microsoft Foundry or a custom gateway. User-side causes like these appear under "Auto mode cannot determine the safety of an action" and "Agent terminated early due to an API error".